A **Draining** bucket, one that a workspace used before and none uses now, keeps that status in Enterprise Frontier Safeguards (beta) even when it fails Anthropic's daily check. The Claude Console doesn't relabel this customer-owned bucket **Failed last check**. The failure can show up elsewhere: Anthropic usually sends an email about it, and for Amazon S3 the Admin API `status` object of type `draining` includes `healthy` (whether the latest check passed) and `last_checked_at` (when that check ran).